**Q: Our team wants a desktop tool that captures Zoom meetings for internal compliance. I've heard the Zoom plugin for Claude outlines this, with special accounts joining and the data going to an in-house pipeline. Have I got that right?**

That matches it. The Zoom plugin in Anthropic's knowledge-work-plugins repository calls this the "compliance-focused recorder assistant," one of the high-level scenarios in its Meeting SDK Electron skill. Entry to the meeting goes through a controlled join flow for operator accounts. Two SDK modules, recording and raw data, capture the meeting artifacts. From there the data moves to an internal compliance pipeline.